# Worked example: a federation rule for one branch

Suppose a pipeline presents a JWT whose `sub` (subject) claim is `repo:my-org/my-repo:ref:refs/heads/main`, the example value in the documentation for the Anthropic Terraform provider (public beta). The goal is an `anthropic_federation_rule`, the resource that binds an external OIDC identity to Anthropic, which applies to that subject and mints tokens for one service account.

```terraform
resource "anthropic_federation_rule" "example_federation_rule" {
  issuer_id = "fdis_01SDCCSbTxrXDpWc1phhtcfK"
  match = {
    subject_prefix = "repo:my-org/my-repo:ref:refs/heads/main"
  }
  name        = "prod-deploy-pipeline"
  oauth_scope = "workspace:developer"
  target = {
    service_account = { service_account_id = "svac_01SDCCSbTxrXDpWc1phhtcfK" }
  }
  workspace_id = "wrkspc_01AbCdEfGhJkLmNpQrStUvWx"
}
```

**The subject.** Because the `subject_prefix` value has no trailing `*`, the verified `sub` claim has to equal it exactly. A value ending in `*` behaves differently: `repo:my-org/my-repo:*` would be a prefix match, covering any subject that begins with the text before the asterisk.

**The audience.** This configuration sets no `match.audience`, yet the token's `aud` claim is still checked. With the field omitted, `aud` must equal the audience that Anthropic expects for the issuer. Adding `audience` to `match` would override that default and demand an exact match against `aud`, or against any one element if the claim is an array.

**The target.** Tokens minted through the rule act as the identity in `target`. That block requires a single nested attribute, `service_account`. The optional String `service_account_id` within it holds the tagged ID of the service account to mint tokens for, here `svac_01SDCCSbTxrXDpWc1phhtcfK`.